# How to build a workspace change feed, and what it will miss

A change feed lists configuration changes in a Claude Managed Agents workspace. Webhooks (beta) can supply it for agents, environments and vault credentials, within known limits.

**Step 1: subscribe to agent events.** Choose `agent.created`, `agent.updated`, `agent.archived` and `agent.deleted`. They track the lifecycle of agent resources and are separate from the agent events on a session's event stream. Label `agent.updated` as "new version published", since that is its only trigger.

**Step 2: subscribe to environment events.** Add `environment.created`, `environment.updated`, `environment.archived` and `environment.deleted`. Allow a deletion entry to follow an archival entry, because deleting an archived environment still emits `environment.deleted`.

**Step 3: subscribe to credential events.** Add `vault_credential.created`, `vault_credential.archived`, `vault_credential.deleted` and `vault_credential.refresh_failed`, along with `vault.archived` and `vault.deleted`. Archiving or deleting a vault emits the matching credential event for every credential inside it. A credential entry can therefore come from a direct action or from a vault-level one, and the vault events help readers tell which.

**Step 4: highlight refresh failures.** `vault_credential.refresh_failed` applies to `mcp_oauth` credentials. It fires when the refresh token is invalid or when the OAuth server returns an irrecoverable error, meaning the credential cannot be refreshed.

**Gaps to state in the feed's header:**

- Agent updates that create no new version send nothing.
- An environment update that changes no field sends nothing.
- Re-archiving an archived environment sends nothing.
- Work items of an environment have no webhook events at all.